No amount of Claude API traffic from a linked Console organization turns into a charge on the Claude Max, Ultra, or Team plan behind it. With every credit gone, requests stop until the next monthly API credits land. A developer who can't wait that long has two options: buy credits, or enable auto-reload, which adds credits to the purchased balance. Both are on the Claude Console's Billing page at `platform.claude.com/spending/billing`.